**Declaring dialog kinds from a browser app**

A browser app that declares one or more supported dialog kinds must also supply `onUserDialog`, because a non-empty list requires it. The list is passed to the browser SDK's `query()` and travels on `initialize`. Version 0.3.307 of the Claude Agent SDK for TypeScript introduced it under the name `supportedDialogKinds`.